The Anthropic access token is the credential a GitHub Actions job actually uses to call the Claude API under Workload Identity Federation (WIF). The Anthropic SDK gets it on first use, keeps it cached, and renews it automatically before it runs out. It should not be confused with the GitHub-issued identity token, a separate credential that is exchanged to obtain it and that expires about 5 minutes after GitHub issues it.